**Q: Curious about where things end up when Claude pulls a page for me. Does the site on the other end keep any record, and where does the page text go?**

With Claude's web fetch tool, the fetched content is returned in the API response, so your application receives it in a `web_fetch_tool_result` block.

The site may keep a record. Website publishers might retain request data, such as the URLs that were fetched and request metadata, under their own policies. This holds even though web fetch is eligible for zero data retention (ZDR). That eligibility has its own conditions too: restrictions apply to Covered Models, and `web_fetch_20260209` and later versions are not eligible for Legacy ZDR or EFS ZDR by default because they use dynamic filtering.